A bakery owner receives a costing sheet whose formulas passed an automated check, yet Excel offers to repair the file. One formula rounds a price but was written without saying how many digits to keep.

Anthropic's xlsx skill, in the anthropics/skills repository, describes this gap in its recalculation check. The skill runs `scripts/recalc.py`, which has LibreOffice compute the workbook's formulas and reports the errors it finds. A missing `)` in a formula is caught and reported as `unbalanced brackets`. A formula with too few arguments is not reported. The skill's example is:

```
=ROUND(A1)
```

LibreOffice returns a value for that formula, so the check stays quiet, while Excel may offer to repair the file. A clean result from `recalc.py` therefore does not confirm that each function received all the arguments it needs.